The 2026 State of AI Agents Report, based on a late-2025 survey by Anthropic and the research firm Material, found that 57% of organizations deployed AI agents for multi-stage workflows. That figure includes a smaller group, 16% of organizations, that had progressed to cross-functional processes, meaning processes that span multiple teams. The 16% is counted within the 57% and is not added to it.